Sometimes the request returns a 404, and after a credential swap it returns an empty `data` list. Either way, a developer at a construction-bidding platform can't see which of his customers qualify for Anthropic's safeguards program. His customers go through his platform and don't apply to Anthropic directly, so he does expect a list.

He is requesting the newest version of the eligibility list for Enterprise Frontier Safeguards (EFS) on Claude Platform. Both symptoms call for the same checks:

1. The credential isn't from the platform's internal organization.
2. The organization is approved to offer EFS.
3. The organization has accepted the EFS terms.

The download needs both the approval and the accepted terms, so one without the other isn't enough. If the 404 error remains or the `data` list is empty, he should ask his Anthropic account team.